**Design note: recording Plugin installation settings in an internal admin tool**

The tool writes settings for organization-owned Plugins through the Set Plugin Installation Setting endpoint of the Claude Plugins API, `POST /v1/organizations/plugins/{plugin_id}/installation_settings/{target}`. That API is open to Claude Enterprise organizations only, excluding those with HIPAA readiness enabled.

**Record key.** The endpoint returns a `BetaPluginInstallationSetting` object: the setting that one Plugin holds for one target, meaning the whole organization or one RBAC Group. No setting ID comes back, because the object has none. It is addressed by Plugin ID plus target, so the tool's table uses that pair as its key.

**Stored fields.** An example 200 response has six fields: `created_at`, `installation_preference`, `plugin_id`, `target`, `type` and `updated_at`. The `type` value is `"plugin_installation_setting"`, and `target` is an object, `{"type": "organization"}` for the organization-wide setting. The tool saves all six.

**Confirmation prompt.** A write to the `organization` target cuts the Plugin off from its marketplace's default, even if the value written is identical to that default. The tool therefore asks the administrator to confirm before such a write.

**Headers.** Sending `anthropic-beta: ce-plugins-2026-09-01` is optional. Any request without it has to include `anthropic-version`, so the tool leaves the beta header out and always sends `anthropic-version: 2026-10-21`.

**Error logging.** Besides the general HTTP errors, the endpoint can answer with status 403 and the code `sandbox_egress_restricted`. The code sits in the response body at `error.details.error_code`, so the tool logs that field next to the HTTP status.